**Q: I'm new to running a gateway. The provider behind it refused a request with `Unexpected role "system"`, and then the system text showed up in a user message. Did Claude Code do that?**

Yes. For Claude Opus 4.8, models released after it, and unrecognized model IDs, Claude Code sends some reminder and attachment text as `role: "system"` entries inside the `messages` array. These are mid-conversation system messages. When the upstream provider behind your LLM gateway rejects such an entry, Claude Code moves that text into user messages and retries once.

If the retry succeeds, later requests in the same conversation keep the text in user messages. That lasts until the developer runs the `/clear` command or the conversation compacts.